A fund administrator wants a safety net so that odd transactions matching no specific mapping still get booked somewhere. She also asks whether she could keep two such nets.

The net is the default rule in the Tres Finance ERP rule engine, the catch-all fallback for all account fields. Only one default rule is allowed per integration, so a second is not an option.

The `tres-erp-rule-suggestions` skill in the TRES Finance plugin for Claude Code marks it in two places. In the `upsertRule` mutation, which applies a rule through the tres-finance MCP server, the default rule uses `type: "DEFAULT"`. In `rules.json`, the file where Claude writes the approved rules before applying them, it is marked with:

```json
"is_default": true
```

More specific rules take precedence over the default for any account field they set.